The `AnthropicRolesAssumeWithExternalIdAndPurpose` statement is the `sts:AssumeRole` grant in the trust policies of the ingest, read, maintenance, media-erasure and verify roles in Anthropic's Enterprise Frontier Safeguards (EFS) CloudFormation template for a customer-held S3 bucket. It trusts only principals in AWS account 804820989669 whose ARN matches `role/anthropic-storage-broker-*` and whose `aws:PrincipalOrgID` is Anthropic's AWS organization. The call must also carry the correct `sts:ExternalId` and an `sts:SourceIdentity` that the role allows. The ARN check is:

```yaml
ArnLike: {"aws:PrincipalArn": "arn:aws:iam::804820989669:role/anthropic-storage-broker-*"}
```